An environment artist who rarely writes code has had a colleague connect Claude Code to her editor. She is now looking at a blank prompt and wondering whether she has to learn tool names or a special syntax.

With the Unreal Engine Skills plugin connected to Unreal Editor's MCP (Model Context Protocol) server, she can ask Claude for work naturally. The plugin's listing offers these example prompts:

- "Spawn a BP_Enemy at the player start location"
- "Create a new material instance from M_Base with roughness set to 0.3"
- "Add a Niagara emitter to the campfire actor"
- "Set up a montage in Sequencer for the intro cutscene"
- "Run the automation tests for the inventory system"

Each one names an action and its target in a single sentence. The plugin lists toolsets, describes their schemas and invokes tools with validated arguments to carry out the request.